A finance director at a manufacturer with several hundred staff is drawing up a shortlist of spending tools that work with Claude. For each vendor she notes where it is based, where it has offices and what size of customer it works with. Payhawk's listing in the Claude marketplace supplies those entries. Payhawk, the spend management company behind the Payhawk plugin for Claude, is headquartered in London and has offices across Europe and the US. According to the listing, it serves mid-market and enterprise companies in 33 countries. The director records the figure of 33 as Payhawk's own claim on the listing.